When tracing which Claude API calls fall under the Managed Agents data handling terms, look for three paths. Those terms state no HIPAA eligibility and no eligibility for zero data retention (ZDR), with one ZDR exception for self-hosted Managed Agents under Legacy ZDR. The beta feature's covered endpoints correspond to its agent, session and environment resources:

```
/v1/agents
/v1/sessions
/v1/environments
```